A helper that stamps the deferral flag onto each item in a tool list will also stamp the search tool, and the Claude API then refuses to process the request. The remedy is to leave the tool search tool's entry without `defer_loading`, for instance `{"type": "tool_search_tool_regex_20251119", "name": "tool_search_tool_regex"}`. The failure is an HTTP 400 with this body:

```json
{
  "type": "error",
  "error": {
    "type": "invalid_request_error",
    "message": "At least one tool must have defer_loading=false. All tools cannot be deferred."
  }
}
```